**The Connection section and the configuration window sidebar**

**Connection** is the section to complete first in the in-app configuration window, where Claude Desktop is set up for third-party inference. It is one of the setting groups in the window's sidebar, and those groups are organized the same way as the configuration reference for Claude Desktop on 3P. After **Connection**, work down the sidebar through whichever sections the deployment needs.